**Q: Which server does tres-tx-story talk to, and what's its first call?**

Every call made by `tres-tx-story`, the transaction-explaining skill in the TRES Finance plugin for Claude Code, goes through the `TRES Finance MCP` server. Its URL is `https://ai.tres.finance/mcp`. The skill opens with an authentication step: it calls `get_viewer`, passing no arguments, to verify the session. Fetching the transaction by its hash comes after that as the second step, followed by parsing the data and rendering the diagram of asset movements.